**API Services** is the Okta app integration type (OIDC, machine-to-machine) used to federate a workload to the Claude API through Workload Identity Federation. Create the integration in the Okta Admin Console and note the Client ID that Okta generates. Next, configure the default authorization server, or a new custom one, with an audience, a scope, an access policy and any custom claims to match on. Exact navigation depends on the Okta org configuration and admin console version.